**`session.status_running` after idle triggers another MCP auth attempt**

`session.status_running`, when it follows `session.status_idle`, marks the point at which a Claude Managed Agents session retries failed MCP (Model Context Protocol) authentication. The sequence applies when a vault credential is invalid for a declared MCP server: the session is created, a `session.error` event describes the failure, and the next idle-to-running transition brings a new attempt to authenticate to that server.